`btgt_` and `capp_` are the prefixes of the two IDs that a Claude Tag detach request needs. The `capp_` ID identifies the Bundle, a named set of access for Claude, and the `btgt_` ID identifies the Bundle target, one attachment to a Slack channel or workspace. Before sending the request, look up where the Bundle is attached. That lookup supplies the target's ID and reveals other attachments that would keep the access alive. The Claude Tag API is in beta and open to Claude Enterprise organizations only.